**Q: One line on my RFQ has no geometry estimate. From what I can tell, quote-build loses rung 3 for that line but can still work out hours. True?**

True, with two conditions. In the Claude for Manufacturing plugin, the quote-build skill's hours ladder runs from current routing to closed-job actuals to the confirmed design (rung 3) to first principles (rung 4). A line without a geometry estimate has no rung 3, and the ladder runs on what exists. First, the skill tells Claude to say that the design step did not run and why. Second, in Chain 1, the RFQ-to-quote chain, the ladder runs only after Gate 3, where the estimator confirms the design, tolerance reading and operation list.